A team on GitLab that wants Claude to review every merge request can't use Code Review, which covers GitHub repositories, but it can run Claude in its own CI with GitLab CI/CD. GitHub teams have the same choice through GitHub Actions. Either way, pipeline events act as the trigger and the team's CI runners do the work. The requirement is a Claude API key or cloud provider credentials.